Model discovery in Claude Code, enabled with `CLAUDE_CODE_ENABLE_GATEWAY_MODEL_DISCOVERY=1`, fetches the model list from an Anthropic Messages format gateway at startup and fills the `/model` picker with the results. Turning off nonessential traffic doesn't stop it. The discovery request goes only to your gateway, the one that `ANTHROPIC_BASE_URL` points at, so Claude Code still sends it.